# Worked Example: One Claude Tag Workspace, Several Channels

Consider a hypothetical workspace running Claude Tag, which gives Claude its own accounts in shared channels under a model called agent identity.

**Setup.** The admin defines a workspace-level identity, the baseline connections and skills Claude holds everywhere, and all channels inherit it by default. The admin then adds channel-level overrides, of the kind Anthropic describes: GitHub and the data warehouse for the engineering channel, and a CRM connection limited to one private channel.

**A repo request.** A PM in the engineering channel has no direct access to a repo and asks Claude to read it. The request can succeed if the channel's profile grants Claude that permission. Agent identity asks "what can this agent do in this compartment?" in place of "what can this user do?", which departs from per-user Access Control Lists. Anthropic calls this unusual but necessary for autonomous, multiplayer agents.

**A warehouse request.** Different API keys can connect to one service at different permission levels. Here Claude holds a read-only key in a general channel and a key with write access in the data team's private channel, so only the latter supports a write.

**A memory question.** The data team's channel is private, so it has a distinct identity; public channels share the workspace-level one. What Claude learns in the private channel never shows up in the wider workspace. Likewise, a legal channel's identity cannot reach code that wasn't granted there.

**A cross-system question.** Where the grants allow it, Claude can pull a Slack thread, a Drive doc, a tracker ticket and a warehouse query into one answer that no single tool could provide. Running Claude Tag internally, Anthropic found that its value compounds with tool and context access for this reason.